A university's teaching-support developer schedules a bot to sit in on Zoom lectures and capture them. Lecturers are rarely punctual, and some mornings the bot is told the session isn't running. He wants to know how long it should keep trying.

The Zoom plugin's Meeting SDK Bot (Linux) guide, in the anthropics/knowledge-work-plugins repository, lists two join errors that allow retries, each with a time limit:

- `MEETING_FAIL_MEETING_NOT_EXIST` means the meeting has not started. The bot should retry only if the current time is before the meeting's end time.
- `MEETING_FAIL_MEETING_NOT_START` means the meeting hasn't started. The bot should retry until the start time.

The two codes look alike, but the cutoffs differ: end time for the first, start time for the second. The guide has the bot fetch meeting details from the Zoom REST API before joining and store the start time.